**Exercises: Timing and the Claude Managed Agents Event Stream**

A Claude Managed Agents session (beta) delivers events over a Server-Sent Events (SSE) stream at `GET /v1/sessions/{id}/events/stream`. In the TypeScript below, `openStream` and `sendMessage` are application helpers that open that stream and post a user message.

**Exercise 1.** Which version can miss events?

```ts
// Version A
await sendMessage(sessionId, text);
const stream = await openStream(sessionId);

// Version B
const stream = await openStream(sessionId);
await sendMessage(sessionId, text);
```

*Answer.* Version A. A stream delivers only what occurs after it opens, so anything emitted between the send and the open never reaches it. Version B is the correct order.

**Exercise 2.** Version A ran, and a quick status transition fell into that window. Is it gone?

*Answer.* It is gone from that stream only. Listing the session's events returns it.

**Exercise 3.** A session has been running for some time. Does a new stream begin by reporting its current state?

*Answer.* No. Neither current state nor historical events are replayed. The full history comes from `GET /v1/sessions/{id}/events`, which is a paginated list.

**Exercise 4.** A client with live previews enabled (incremental `event_delta` text ahead of the buffered `agent.message`) drops and reconnects while a model request is running. What does it see for that event?

*Answer.* No deltas, because a connection opened after a model request started gets none for the in-flight event. The client should apply the consolidation pattern: open the stream, fetch the history, and dedupe by event ID. The history fetch supplies any buffered events emitted during the gap.